To attach one header of his own to a Claude call, the author of a board-game rules explainer has patched the library's internals. The Anthropic Python SDK makes that patch unnecessary. Three request options carry values that its types don't document: `extra_headers` for a header, `extra_query` for a query parameter and `extra_body` for a body field.

```python
from anthropic import Anthropic

client = Anthropic()

response = client.messages.with_raw_response.create(
    max_tokens=1024,
    messages=[{"role": "user", "content": "Explain castling in chess."}],
    model="claude-opus-5-6",
    extra_headers={"my-header": "my-value"},
)
```

The header name and value here are placeholders. These options come with a security warning. When an extra value has the same name as a documented parameter, the extra value overrides it. The author should therefore fill `extra_headers`, `extra_query` and `extra_body` only with trusted input data, such as constants in his own code, and never with text that players type in.